**Choosing an RNA-seq aligner when memory is low**

When memory is low, hisat2 is the aligner to pick for an RNA-seq gene expression analysis with the nf-core rnaseq pipeline; otherwise the recommended choice is star_salmon. This guidance comes from the nextflow-development skill in the bio-research plugin of Anthropic's knowledge-work-plugins repository, which treats the aligner as a decision that Claude checks with the user in Step 5 (Configure & Run).